New and returning users of a flashcard app for nursing students share one entry screen. The developer adding Claude accounts needs a label that reads well for both groups, and "Sign in" seems wrong for someone who has never registered.

The sign-in button of Claude Platform OAuth has six listed phrases, and a developer can use any of them. Four end in "with Claude":

* Sign in with Claude
* Sign up with Claude
* Continue with Claude
* Log in with Claude

Two begin with "Link your Claude":

* Link your Claude account
* Link your Claude identity

For the shared screen she picks "Continue with Claude" and puts the button next to the app's other sign-in options. Claude Platform OAuth is in beta and might not be suitable for production use; its endpoints, parameters and behavior can change.